The AutoRFP.ai connector for Claude provides seven tools, as shown in its Claude marketplace listing:

- `get_project`
- `list_content`
- `list_content_usage`
- `list_projects`
- `list_requirements`
- `list_tags`
- `search_content`

AutoRFP.ai is described there as AI RFP (request for proposal) software with source-grounded answers. Five of the tool names begin with `list_`, one begins with `get_` and one with `search_`. An AutoRFP.ai account is required.